After a deploy, an on-call engineer sees the process that feeds Claude Managed Agents (CMA) sessions into sandbox pods stop moments after launch with a failure status. He wonders whether it will eventually fall back to a different API address if he leaves it alone.

It will not. Running `cma-dispatcher`, or the equivalent `cma-dispatcher serve`, starts the dispatch loop, and startup depends on one check: `work/stats` has to succeed for the environment named in `ANTHROPIC_ENVIRONMENT_ID` at the address in `ANTHROPIC_BASE_URL`. When that call does not succeed, the dispatcher exits non-zero, and it never retries against another host.

His next step is to compare those two variables with the environment he means to serve. `ANTHROPIC_BASE_URL` should be `https://api.anthropic.com` or the team's custom API base URL.